Your chat messages are never read when Claude Code looks through recent sessions to draft auto mode environment entries. What it takes from those sessions in the project is limited to hosts, buckets, and command names from the commands Claude ran. It combines that with the project's git remotes, config files, `README.md`, and `CLAUDE.md`, along with your existing `permissions.allow` and `autoMode` settings. Those are the sources that are always part of the scan run by `/auto-mode-setup`, the command that proposes entries for auto mode's classifier.